Mei, a platform engineer, needs two Claude Code shortcuts. One acts on a single thing she names. The other moves something from one place to another with extra settings. She asks how to pass one value in the first case and three in the second.

The command-development skill in Anthropic's plugin-dev plugin gives a slash command pattern for each. Both use positional arguments (`$1`, `$2`, `$3`) and document them with the `argument-hint` frontmatter field. The single argument pattern is for file operations and targeted actions:

```markdown
---
argument-hint: [target]
---

Process $1...
```

The multiple arguments pattern is for workflows, deployments and comparisons:

```markdown
---
argument-hint: [source] [target] [options]
---

Process $1 to $2 with $3...
```

In the second form the hint lists the values in order, so `[source]` lines up with `$1`, `[target]` with `$2` and `[options]` with `$3`.